A flat-pack furniture helper built on Claude already does well: its baseline scores 0.92 on an eval whose ceiling is 1.0. The developer has several strong prompt ideas and wants to close the remaining gap.

In the `/claude-api hillclimb` workflow, that gap is the headroom, defined as ceiling minus baseline, here 0.08. It has to be compared with the noise floor, the half-width of the paired-difference confidence interval on the target metric at the current number of cases and reps. Suppose this eval's noise floor comes out at 0.10. It is larger than the headroom, so the loop cannot show a real in-scope win, however good the prompt changes are.

The comparison is made before round 1, not after five rounds. When the noise floor exceeds the headroom, the options are more reps, more cases, or a finer-grained metric before starting.